# Runbook: registering a Linked billing app in two sittings

Sometimes the admin is available before the infrastructure team is. The Claude Console allows the setup for Linked billing (a Claude API beta in which customers pay for your product's Claude usage from their own Claude organization) to be split. Both sittings require the Admin role.

## First sitting: registration

1. Open platform.claude.com/customers/oauth-apps and click **Create**. The resulting OAuth app registers your product with Anthropic.
2. Supply the name and the redirect URI, which is where your product receives the browser after a customer approves. The app links this address to a client ID, and the address must obey the redirect URI rules.
3. Under **What the app can do**, confirm that **Bill and link to organizations** is selected. The app's ability to bill customers comes from the `billing:attribution` scope that this option grants.
4. Tick **I accept Linked Billing Terms on behalf of** your organization, which accepts the Linked Billing Beta Terms, then click **Continue**.
5. Click **Skip for now** at the client authentication dialog and again on the **API authentication** screen. The Console creates the app anyway.
6. On **Appearance**, add the homepage and click **Save changes**. Upload a square logo (PNG or JPEG, 256 to 2,048 pixels per side, 2 MB at most), which saves immediately. Customers see the app's initials when there is no logo.

## Second sitting: the skipped settings

Expect warnings on the app's page about what to configure next. The client ID already exists. The remaining work is client authentication (how the back end proves that requests come from the app), an operator service account (the non-human account that bills linked customers), a default workspace, and the decision on whether to get refresh tokens.